While building a tabletop game master bot, a developer starts sketching custom "remember" and "recall" functions so the agent can track campaign history between play nights. Claude Managed Agents covers this with memory stores (public beta), collections of small text documents that persist across sessions, and it has no dedicated memory tools to look for.

Each store attached through a session's `resources[]` array is mounted in the session container at `/mnt/memory/<store-name>/`. On cloud sandboxes this is a FUSE mount, so the store appears as a filesystem directory. The agent works on it with the standard file tools: `bash`, `read`, `write`, `edit`, `glob` and `grep`. The game master can `grep` for a character's name, `read` the matching file, and `edit` it after the night's events, provided the store is attached with `"read_write"` access.